# Exercise: repair an approval handler for Claude Managed Agents (TypeScript)

This handler is meant for an `agent.custom_tool_use` event, a request for the client to run one of its own tools, with `evaluated_permission` equal to `"ask"`. The developer wrote `approvedByUser` and `callTool`. Find two defects.

```typescript
const approved = await approvedByUser(event.name, event.input);
if (!approved) return;
await client.beta.sessions.events.send(session.id, {
  events: [{ type: "user.tool_confirmation", tool_use_id: event.id, result: "allow" }],
});
await client.beta.sessions.events.send(session.id, {
  events: [{
    type: "user.custom_tool_result",
    custom_tool_use_id: event.id,
    content: await callTool(event.name, event.input),
  }],
});
```

**Defect 1: refusals go unreported.** An `"ask"` call gets a confirmation regardless of the answer. Remove the early return, set `result: approved ? "allow" : "deny"`, and wrap only the second `send`, which runs the tool and returns its output, in `if (approved)`.

**Defect 2: the output has the wrong shape.** `content` is an array of blocks, so the tool's text belongs inside one:

```typescript
content: [{ type: "text", text: await callTool(event.name, event.input) }],
```

For a test runner, the block would read `{ type: "text", text: "All 42 tests passed." }`, placed beside `custom_tool_use_id`.

**Inspecting the session afterward.** Events can be fetched on demand instead of streamed. The `list` method takes the session ID, and the events are in `data`:

```typescript
const events = await client.beta.sessions.events.list(session.id);
for (const event of events.data) {
  console.log(`${event.type}: ${event.id}`);
}
```

Each printed line pairs an event type with its ID, so the `agent.custom_tool_use` line shows the value, in the style of `sevt_abc123`, that both replies refer to.